How many points does extra spend buy on Anthropic's internal defect-search benchmark? Spending 2.2 to 3.4 times the cost of a setup with Claude Sonnet 5.5 subagents bought 3.2 to 7.5 more points. Spending 1.5 to 2.4 times the cost of Claude Opus 5.5 alone at `high` effort bought 1.6 to 5.9 more. Both ranges describe one option swept from `low` up to `high` effort: Claude Fable 5.2 running alone.